One malformed plugin entry in an organization's managed settings doesn't cancel the rest: Claude Code warns, removes that entry from `enabledPlugins`, and continues enforcing the others. Two situations cost the entire key, again with a warning. The first is a value that isn't a map of plugin IDs, and the second is a map with no valid entry. This handling requires Claude Code v2.1.282 or later.